A support lead at a self-storage company flags a transcript in which the chatbot quoted a late fee grace period that appears nowhere in the rental terms. The developer, who built the bot on the Claude API, currently catches such slips by skimming random conversations on Fridays.

An answer with no basis in the provided information is a hallucination, and two guardrails for Claude customer support chatbots target it. The first is to reduce hallucination by implementing fact-checking mechanisms and citations, which ground responses in the information provided to Claude. A statement about fees then points back to the rental terms. Anthropic's citations recipe is at https://platform.claude.com/cookbook/misc-using-citations.

The second is to cross-check information: verify that the agent's responses align with the company's policies and known facts. For the storage company, that means comparing what the bot says about fees and access hours with the current policy.